**Can I pull `data.session_id` out once at the top of my Managed Agents webhook handler and use it for every event?**

Read the ID inside each branch instead, because the field you need depends on the event type in `data.type`. A `session.status_idled` event points to its session through `data.session_id`, while a `vault_credential.refresh_failed` event points to the credential through `data.vault_credential_id`, which is useful when alerting on-call. With the Python SDK, after `client.beta.webhooks.unwrap()` has returned `event`:

```python
data = event.data
match data.type:
    case "session.status_idled":
        session = client.beta.sessions.retrieve(data.session_id)
        notify_user(session)
    case "vault_credential.refresh_failed":
        alert_oncall(data.vault_credential_id)
```

Here `notify_user` and `alert_oncall` are your own functions. The generic `data.id` field is no shortcut, since it is deprecated.